**Q: I'm new to Anthropic's Terraform provider. Is there a way to manage Claude skills with it, and what counts as a skill there?**

Yes, the resource is `anthropic_skill`. It manages a Claude skill, which is a directory of files with a `SKILL.md` at its root. You declare those files in `file` blocks inside the resource.

The provider's source address is `anthropics/anthropic`, and `terraform init` installs it from the Terraform Registry for any configuration that uses `source = "anthropics/anthropic"`. That is the only official address. A provider runs with access to your Anthropic credentials, so one installed from another address could read them. The Anthropic Terraform provider is in public beta, and Anthropic says there may be breaking changes that require updates to your configuration.